Suppose two programs each need a Claude Developer API key. The first is a tool on your own laptop that only you run, and it prompts for a key; give it a personal key. The second is a nightly script that a whole team depends on and nobody watches. If that script must use a key, it needs one that survives any single person's departure, and the type with that property is the service account key.